**Tenant allowlists do not control access to `claude.ai`**

An administrator who wants to control the use of personal Claude accounts on `claude.ai` cannot do so with the Claude for Government tenant allowlist. That allowlist is checked only on Claude for Government traffic, where it refuses requests that authenticate as an unlisted tenant, and `claude.ai` is a different host. This boundary applies to the tenant restriction that a network proxy activates by adding the `Anthropic-Allowed-Tenant-Ids` header.